The `/write-query` skill in Anthropic's Data Analyst plugin sets three structure rules for the SQL that Claude writes, all about CTEs, the named query steps defined in WITH clauses. Claude is to use CTEs for readability when a query has multiple logical steps. Each logical transformation or data source gets one CTE. Names should be descriptive, and the skill's examples are `daily_signups`, `active_users` and `revenue_by_product`.